**Q: My Go call to Claude succeeds and I can range over `message.Content`, but what's the way to tell which items are text so I can print them?**

Each item is a content block. With the Anthropic Go SDK (`github.com/anthropics/anthropic-sdk-go/v2`), call `AsAny()` on the block and assert the result to `anthropic.TextBlock`. Here `message` is the value returned by a successful `client.Messages.New` call:

```go
for _, block := range message.Content {
	if textBlock, ok := block.AsAny().(anthropic.TextBlock); ok {
		fmt.Println(textBlock.Text)
	}
}
```

The two-value form of the assertion does the filtering. For a text block, `ok` is true and `textBlock.Text` contains Claude's words. For anything else, `ok` is false and the loop continues without printing. This is the loop that the Claude API quickstart puts in `main.go`.